Organizations that keep their enterprise content in Box can bring it into conversations with Claude, so that users are able to find that content, analyze it and create with it. Finding covers file search, analysis includes questions asked across documents with Box AI, and creation includes saving files to Box. The integration that makes this link is the Box connector, which appears in the Claude marketplace under the name Box.